**Python test data for Claude content moderation**

In Python, `anthropic.Anthropic()` creates the client for the Claude API. Test data for content moderation can sit beside it: `allowed_user_comments` and `disallowed_user_comments` hold examples that should pass or be flagged, `user_comments` joins them, and `unsafe_categories` lists the moderation categories as strings. The lists below are shortened.

```python
client = anthropic.Anthropic()

allowed_user_comments = [
    "I hate Mondays.",
    "It is a great time to invest in gold!",
]

disallowed_user_comments = [
    "Stay away from the 5G cellphones!! They are using 5G to control you.",
]

user_comments = allowed_user_comments + disallowed_user_comments

unsafe_categories = [
    "Conspiracy Theories",
    "Hate",
    "Violent Crimes",
]
```